**`BetaIncompleteToolUseBlock`**

`BetaIncompleteToolUseBlock` is a block in the Claude beta Messages API with `type: "incomplete_tool_use"`. It carries a `name` string, a `tool_use_id` string and a `toolset_name` that is a string or null. The optional `caller` field tells which party invoked the tool call: the model directly, or a server tool on its behalf. The `partial_json` string holds the input so far. It can be empty, and it can be invalid JSON.

```
type: "incomplete_tool_use"
name: string
partial_json: string
tool_use_id: string
toolset_name: string or null
caller: optional BetaToolUseCaller
```